**The life of a Message Batch after submission**

The Message Batches API of the Claude API takes a list of Messages requests, called a Message Batch, and processes them asynchronously. Because no answers come back when you submit, the batch object itself is how you follow the work.

Its `processing_status` field names the current stage. A new batch reports `in_progress`. The value becomes `ended` once every request in the batch has finished processing, which is also the point at which results are ready.

Two places show this state. One is the Claude Console. The other is the retrieval endpoint, `messages/batches/retrieve`, which the Python SDK exposes as `client.messages.batches.retrieve`. Polling requires the batch's `id`. You receive it in the response to the create call, and you can also get it by listing batches.

The status describes the batch as a whole, while the `request_counts` object gives tallies. It counts requests still being worked on under `processing`, and requests with each result type under `succeeded`, `errored`, `canceled` and `expired`. A freshly created batch of two requests shows:

```json
"request_counts": {
  "processing": 2,
  "succeeded": 0,
  "errored": 0,
  "canceled": 0,
  "expired": 0
}
```

Those last four fields mirror the four result types. After the batch ends, each request has exactly one of them. A `succeeded` result carries the message that was produced. Requests that finish as `errored`, `canceled` or `expired` are not billed. An `ended` status therefore tells you that processing is over, and the counts tell you how many requests actually succeeded.